Program status and enforcement status are the only things that Anthropic adds to a Claude Platform user profile, the record for one end customer who uses Claude through your product. The rest of the profile is whatever your platform sent about that customer. Conversation content is not part of it, so the profile holds the details you supplied, any statuses that Anthropic set, and nothing further.